**`size_bytes` for a Skill's output file**

`size_bytes` gives a file's size in bytes, and `filename` gives its name. Both come from the result of `client.files.retrieve_metadata(file_id=file_id)`, a Files API call in the Anthropic Python SDK. For a document created by an Agent Skill, the `file_id` argument is the identifier found in the code-execution tool result blocks of the Claude Messages API response.

```python
file_info = client.files.retrieve_metadata(file_id=file_id)
print(f"Filename: {file_info.filename}, Size: {file_info.size_bytes} bytes")
```